Work on Agentforce `.agent` files runs from authoring and discovery through scaffolding, deployment, testing, securing and optimization. These seven activities together make up the Agentforce Agent Development Life Cycle. On claude.com, the Claude marketplace carries a plugin that spans all of them and takes its name from the cycle's initials: Agentforce ADLC.